A subagent that loops over tool calls on Claude Haiku 5.5 receives no injected context awareness tags, which is a change from Claude Haiku 4.5. If the developer wants that subagent to know the budget it must work within, the budget has to be supplied explicitly. The Claude Platform feature for doing so in an agentic loop is called task budgets, and it is in beta.